For Claude to act in a company tool such as Datadog or a data warehouse while people work with it in Slack channels, it needs its own way into that tool. An admin supplies one by adding a credential for Claude, for instance an API key for Datadog or a service account for the warehouse. In Claude Tag, the feature that gives Claude this credential is called a connector.